Claude Opus 5.6, the current Opus model, costs less than the legacy Claude Opus 4.6: $4 / $20 per million input / output tokens, against $5 / $25. Its reliable knowledge cutoff is October 2026, while that of Claude Opus 4.6 is May 2025. Both models have a 1M-token context window and 128K max output. In Claude Opus 5.6, adaptive thinking (the model deciding how much to think) is always on.